**How to provision a workspace and its first developer in one script**

New product teams on Claude Platform often get their own workspace, which separates their API usage from other teams' while billing stays centralized. Workspaces and organization members belong to the organization level, so the automation calls the Admin API and needs Admin API credentials. The same API also lists and archives workspaces.

In the Anthropic Python SDK the endpoints sit under `client.organization.workspaces`. With an Admin API key in the `ANTHROPIC_API_KEY` environment variable, the script creates the workspace and then adds an existing organization member to it:

```python
import anthropic

client = anthropic.Anthropic()

workspace = client.organization.workspaces.create(name="Production")
print(f"id: {workspace.id}")
print(f"name: {workspace.name}")

member = client.organization.workspaces.members.add(
    workspace.id,
    user_id="user_01WxYzAbCdEfGhJkMnPqRsTu",
    workspace_role="workspace_developer",
)
print(f"user_id: {member.user_id}")
print(f"workspace_role: {member.workspace_role}")
```

`create` returns an object whose `id` carries the `wrkspc_` prefix. That ID goes into `members.add` as the positional argument, while the user and role are keywords. The response echoes `user_id` and `workspace_role`.

To run the script with an access token that has the `org:admin` scope, change the environment and leave the code alone:

```bash
unset ANTHROPIC_API_KEY
export ANTHROPIC_AUTH_TOKEN="<org:admin access token>"
```

The `unset` line matters. If both variables hold values, the SDK sends the API key and not the token, and the `ant` CLI does the same.

Teams writing the script in another language start from a differently spelled path: `client.Organization.Workspaces` in C# and Go, `client.organization().workspaces()` in Java and Rust, and `$client->organization->workspaces` in PHP.